`express-rate-limit`, backed by a `rate-limit-redis` store with the prefix `rl:`, is how the Zoom plugin's Marketplace Publishing & ISV Guide (in Anthropic's knowledge-work-plugins repository) implements per-customer rate limiting for multi-tenant apps. The example limiter covers `/api/` and allows each customer 100 requests per one-minute window. Its key is the `x-account-id` header, with `req.ip` as the fallback.

```javascript
const rateLimit = require('express-rate-limit');
const RedisStore = require('rate-limit-redis');

const apiLimiter = rateLimit({
  store: new RedisStore({
    client: redisClient,
    prefix: 'rl:'
  }),
  windowMs: 60 * 1000, // 1 minute
  max: 100, // 100 requests per minute per customer
  keyGenerator: (req) => {
    // Rate limit per customer account
    return req.headers['x-account-id'] || req.ip;
  }
});

app.use('/api/', apiLimiter);
```